A small agency that builds websites for local businesses has its staff on the Claude Team plan. The owner asks everyone to jot down their Claude Code use in a shared spreadsheet, and half the rows stay empty.

Neither analytics API solves this. The Claude Code Analytics API omits usage from subscription sign-ins, and the Claude Enterprise Analytics API is limited to Claude Enterprise organizations. Two other options remain.

The first is the Analytics dashboard in claude.ai, available on Team and Enterprise plans, so the agency qualifies; it is described at `https://code.claude.com/docs/en/analytics`. The second is OpenTelemetry export from Claude Code, which works on any plan and also suits custom metrics and alerting; see `https://code.claude.com/docs/en/monitoring-usage`.

The owner can replace the spreadsheet with the dashboard. For a freelancer signed in with Pro or Max, OpenTelemetry export is the option that applies.